**`PreToolUse` hooks on Claude Code subagents**

A `PreToolUse` hook on a Claude Code subagent validates an operation before it executes. A subagent is a specialized assistant that runs in its own context window with specific tool access, and this hook adds more dynamic control over how it uses those tools. It is useful when some operations of a tool should be allowed and others blocked. One example is a subagent that has the Bash tool, with a hook script that rejects commands containing common SQL write keywords.